**Claude Code mods and the interface**

A Claude Code mod is a plugin whose hook code runs inside Claude Code. It can draw an interface of its own, including panes, a band above the prompt, buttons, and text fields. It can also change parts of the interface that Claude Code already draws. What a mod draws can be interactive: the mod handles button presses and input, and it can keep state both between redraws and from one session to the next.